**Q: An older snippet in our repo sends a `fast-mode-2026-02-01` header to the Claude API. A teammate says it's obsolete and `speed: "fast"` is all anyone needs now. True?**

Not for every model. Fast mode, Claude's premium-priced option for faster output, has a status that depends on the model, and some models still require the `fast-mode-2026-02-01` beta header in Messages API requests. For those models the header goes along with `speed: "fast"`, so you send both.

Before deleting anything, work through it in this order:

1. Confirm that the model you call has fast mode on your platform.
2. Check that model's fast mode availability listing to see whether it needs the beta header.
3. Set `speed: "fast"` on the request.

Repeat the check whenever you change models or platforms.